Marisol runs a commercial cleaning company, and her customer records are always weeks behind. She means to update them after calls and site visits, but she only remembers when something has already slipped. She wants the records to stay accurate without depending on her memory.

The crm-autopilot skill in Anthropic's small-business plugin, published in the GitHub repository anthropics/knowledge-work-plugins, has a standing mode for this. Standing mode is a scheduled sweep. It changes the skill from a tool the owner must remember to use into one that keeps the CRM (the database of contacts and deals) current on its own.

The plugin installs in Cowork from claude.com/plugins, or in Claude Code with:

```bash
claude plugin marketplace add anthropics/knowledge-work-plugins
claude plugin install small-business@knowledge-work-plugins
```